`/ramp`, the skill that onboards a new student cohort in the legal-clinic plugin of Anthropic's claude-for-legal repository, picks up the memos that `/semester-handoff` leaves behind. Once reviewed, each memo lives at:

```
~/.claude/plugins/config/claude-for-legal/legal-clinic/handoffs/[semester]/[case_id].md
```

At the start of the next semester, `/ramp` reads the handoffs folder for the most recent semester and surfaces the per-case memos for the cases each new student is taking on.